# How to try Blast Radius for one Claude Code session

Blast Radius is a mod for Claude Code, kept in the anthropics/claude-code-playground repository on GitHub. A mod is a plugin with a hooks module that can change what Claude Code does and draw its own interface. This one holds risky shell commands, such as `rm -rf`, and shows what they would change before they run.

**1. Check the prerequisites.** You need Claude Code 2.1.287 or later, where mods load by default. The README reports that the mod was built and tested on 2.1.280 and that `claude plugin validate` passes on 2.1.285. Your `PATH` must include `bash`, `git`, `find` and `du`. Migration reports also rely on the project's own tool, for example `python3 manage.py showmigrations`. You don't install any packages, set any environment variables or write any configuration.

**2. Get the code.**

```bash
git clone https://github.com/anthropics/claude-code-playground.git
cd claude-code-playground/claude-code/mods
```

**3. Validate the plugin, then load it for this session only.**

```bash
claude plugin validate ./blast-radius
claude --plugin-dir ./blast-radius
```

**4. Trigger a hold.** In a throwaway repository, ask Claude for something risky, such as "delete the build folder with rm -rf build".

**5. Answer.** The report offers two buttons. Press `1` for Proceed, which runs the command, or `2` for Cancel, which refuses it. Clicking a button also works, and so does moving to it with Tab and pressing Enter. When the report appears in the band above the prompt rather than in a side pane, the `1` and `2` keys respond only while the input is empty, so clear anything you have typed first.